A weather station dashboard has a broken `primes.py` helper, and its developer wants Claude to propose the repair in a form a program can apply, instead of prose to copy by hand. The text editor tool on Claude Platform fits, because Claude expresses each edit as structured data in the Messages API response.

When Claude wants to change a file, the response has `stop_reason: "tool_use"` and includes a `tool_use` block, which is Claude's request to run the tool. The block carries an `id`, the name `str_replace_based_edit_tool`, and an `input` describing the edit. In an example exchange with `claude-opus-5-6`, the block looks like this:

```json
{
  "type": "tool_use",
  "id": "toolu_01PqRsTuVwXyZAbCdEfGh",
  "name": "str_replace_based_edit_tool",
  "input": {
    "command": "str_replace",
    "path": "primes.py",
    "old_str": "    for num in range(2, limit + 1)",
    "new_str": "    for num in range(2, limit + 1):"
  }
}
```

Here `str_replace` asks to swap `old_str` for `new_str`, which adds the missing colon.